Legacy Zero Data Retention (ZDR) that underpins a company's Business Associate Agreement (BAA) coverage stays in use for protected health information (PHI). Those workloads remain in the Legacy ZDR workspace, inside an organization that lacks the no-PHI record, which is Anthropic's record that an organization doesn't process PHI. Enterprise Frontier Safeguards (EFS, in beta on Claude Platform) goes in a new organization. The company contacts its Anthropic account team about that organization before it accepts the EFS terms.